Limiter types, such as `requests_per_minute`, each get exactly one item in a group's `limits[]` when Claude's Rate Limits API (Admin API) lists a workspace with `include_inherited=true`. A type qualifies if the organization has a value for it on that group or if the workspace overrides it. The item shows the workspace's override where one is stored and the organization's value otherwise. As a result, one group entry can hold overridden and inherited values together.